**Experiment plan: trialling hedged requests on a catalogue lookup**

*Proposal.* Our product-question service on the Claude API has a slow tail. We want to test hedging: when a request reaches a deadline, start a second attempt and use whichever of the two returns first.

*Gate 1: safety.* Hedging is allowed only for operations that are safe to run twice. Reading the catalogue passes. The path that places an order does not, so it stays out of the trial.

*Gate 2: rule out the client.* Before adding attempts, we compare the SDK client's timeout and retry settings with our latency target, and we confirm that we have headroom under our rate limits. Without headroom, retries after 429 errors may themselves be the tail.

*Gate 3: cause of slowness.* We sort the recorded slow tasks into two groups. The first holds tasks that stalled or that were slow through sampling variance, meaning the same input sometimes runs short and sometimes long. Hedging is expected to help mainly there. The second holds tasks that are slow because the work is long. A second attempt at those would be long too, so we expect little gain. If the second group dominates, we drop the trial.

*Cost estimate.* For each candidate deadline, we count the share of recorded tasks that run past it. Each such task pays for an extra attempt, so an earlier deadline that more tasks reach costs more. We will cancel the slower attempt, which lowers what each hedged task pays.

*Report.* We record the slowest-task latency with and without the hedge, the share of tasks hedged, the added spend and the eval score.